A C# developer maintains the catalog search of a public library. The client logs each Claude request, and he wants the monthly reading-list call timed as well. He expects to tack the timer onto whatever the client already runs.

The Anthropic C# SDK treats this differently from the other SDKs. Its middleware, the code that runs around each request and response, is registered on the client as handlers, for example `Handlers = [first, second]`. For a single request, nothing is appended to that list. The developer sets a whole new list of handlers for the request, and they run in the order of that list.

His list for the reading-list call should name both handlers, logging first and timing second, so that logging wraps timing. In every other Anthropic SDK, per-request middleware is placed after the client's middleware.